**Q: How do we make mid-year changes to our AI policy official? Claude wrote the draft.**

Ask Claude to add a section titled "Policy Amendment Process." That is the step Claude Academy's "Generate an AI policy" use case suggests for nonprofits that want to formalize updates made between annual reviews. A request could read: "Add a Policy Amendment Process section to our AI usage policy that covers interim updates when we adopt new AI tools, after policy violations, when regulations change, or based on sector guidance." Those four events are the recommended triggers for revising the policy outside its yearly schedule. The section is optional, and it is something you request from Claude if you want the update procedure recorded in the policy itself.